Sessions in a cooking coach app run long, and the developer has written a helper that moves a cache marker to the newest message block before every call. The helper breaks whenever the message structure changes.

Automatic caching for the Messages API, launched on February 19, 2026, made that helper unnecessary. A developer added a single `cache_control` field to the request body, and the system cached the last cacheable block on its own. As the conversation grew, the system moved the cache point forward, so no manual breakpoint management was required.

The feature worked alongside existing block-level cache control. The cooking app could therefore keep a block-level marker where it wanted fine-grained optimization, and let the request-level `cache_control` field follow the conversation. At launch, automatic caching was available on the Claude API and Microsoft Foundry.